Six best practices mark the investment firms that get the most from AI, at a time when most such firms already use it. The first two concern measurement: recording baselines and testing agents on the team's work. Two more are writing down methods as skills (instructions Claude follows) and redesigning roles for human-agent work. The last two are having Claude write code for calculations that must be exact, and switching to a new model once it matches the current one on scored tests called evals. This claim and list come from Anthropic's guide "The AI investment firm."